Daniel joined a team on Monday and cloned its video app onto a fresh laptop. The project builds for his colleagues, but his compiler cannot find a JSON header:

```
fatal error C1083: Cannot open include file: 'json/json.h': No such file or directory
```

For a Zoom Video SDK for Windows project, the Zoom plugin's Build Errors Guide (in Anthropic's knowledge-work-plugins repository) traces this to the jsoncpp library being either not installed or missing from the include path. It installs the library with vcpkg, a tool that installs C++ libraries:

```powershell
# Install vcpkg
git clone https://github.com/Microsoft/vcpkg.git C:\vcpkg
cd C:\vcpkg
.\bootstrap-vcpkg.bat
.\vcpkg integrate install

# Install jsoncpp
.\vcpkg install jsoncpp:x64-windows
```

Daniel then adds this folder to Additional Include Directories in the Visual Studio project:

```
C:\vcpkg\packages\jsoncpp_x64-windows\include
```